An in-house lawyer at a software vendor set up her contract-review assistant for deals where the company buys. Now the company wants her to review customer deals too, and she has no wish to describe her team and approval chain a second time.

The commercial-legal plugin in Anthropic's claude-for-legal repository handles this with a flag on its setup interview:

```
/commercial-legal:cold-start-interview --side sales
```

This runs only Part 2, the playbook (the team's negotiating positions), calibrated to selling, and writes the answers to `### Sales-side playbook` in the practice profile. With `--side purchasing`, the answers go to `### Purchasing-side playbook` instead. The skill does not re-ask Part 0 (practice setting, role, integrations), Part 1 (team, volume, mix) or Part 3 (escalation matrix), because those parts are side-agnostic and already populated.